**Domain claiming in Claude Enterprise is permanent**

Domain claiming in Claude Enterprise cannot be reversed once it is turned on. It is distinct from domain verification: verifying proves that the company owns its email domain, while claiming routes everyone who signs in with an address on that domain into the organization. After the claim, every future sign-up on the domain lands inside the organization's controls, and personal Claude accounts that members held on the domain are deactivated.